**Q: My plugin's tools show up when I run `/mcp` in Claude Code. That means the integration is validated, doesn't it?**

Not by itself. Tools appearing in `/mcp` output is one of seven items on the validation checklist in the plugin-dev mcp-integration skill. The complete list for an MCP (Model Context Protocol) integration is:

- The MCP configuration is valid JSON.
- The server URL is correct and accessible.
- Required environment variables are documented.
- Tools appear in `/mcp` output.
- Authentication works, whether OAuth or tokens.
- Tool calls succeed from commands.
- Error cases are handled gracefully.

Seeing the tools listed covers the fourth item, and the other six still need their own checks.